Legal Data Hunter, a plugin in the Claude marketplace, lists three things that can be done with its legal database. Loose citations can be resolved, with ECLI, CELEX and case numbers given as the citation types. Searches can use hybrid semantic + keyword filters. The full text of a document can also be fetched.